`platform.claude.com/workspaces/default/resources/mcp-tunnels` is the address of the MCP tunnels page in the Claude Console, and it is where tunnels are archived. An MCP tunnel (research preview on Claude Platform) routes traffic to MCP servers in your private network and is scoped to a workspace. After loading the page, set the workspace picker in the sidebar to the workspace that holds the tunnel. Then open the tunnel's row menu and select **Archive**, which is permanent and takes effect immediately.